A freelance contractor has two days to finish a client's data sync. Midway through long jobs the vendor's service stops accepting her access and returns 401 errors, and the answer is buried somewhere in a long vendor manual.

Her options include Claude.ai, the browser interface for Claude. Anthropic's article "How to integrate APIs seamlessly" (October 27, 2025) says that pasting the API documentation into Claude.ai and asking specific questions about authentication yields concrete implementation guidance in three areas: handling token expiration, refresh logic (obtaining a new token when the old one lapses), and credential rotation (replacing keys or secrets with new ones). The benefit the article claims is getting this guidance without parsing through pages of vendor documentation.

She pastes in the documentation and asks how her sync should deal with a token that expires partway through a job.